**`onUserVideoStatusChanged`**

`onUserVideoStatusChanged` is the video-status callback in the Zoom plugin's Linux Video SDK example. It takes an `IZoomVideoSDKVideoHelper*` and an `IVideoSDKVector<IZoomVideoSDKUser*>*` listing the affected users. The implementation logs the name of each user whose video status changed, and a comment marks that spot as the place to subscribe to video if needed.

```cpp
void BotDelegate::onUserVideoStatusChanged(IZoomVideoSDKVideoHelper* pVideoHelper,
                                          IVideoSDKVector<IZoomVideoSDKUser*>* userList) {
    if (!userList) return;

    int count = userList->GetCount();
    for (int i = 0; i < count; i++) {
        IZoomVideoSDKUser* user = userList->GetItem(i);
        if (user) {
            printf("[EVENT] Video status changed for: %s\n", user->getUserName());
            // Subscribe to video here if needed
        }
    }
}
```